The Coinbase connector for Claude includes six tools for product and market data. They are `coinbase_products_list`, `coinbase_products_get`, `coinbase_products_ticker`, `coinbase_products_candles`, `coinbase_products_book` and `coinbase_products_best_bid_ask`. According to its listing in the Claude marketplace, the connector lets users look up products and market prices, alongside account information such as balances and fees. Access is read-only, and trades are previewed or placed in the Coinbase app.